**Reading a tool_use block**

*First day with Claude tool calls. What fields will my parser see, and can I assume the arguments came from the user?*

Expect four fields in a Claude API `tool_use` block: `type`, `id`, `name`, and `input`.

```json
{
  "type": "tool_use",
  "id": "toolu_01A09q90qw90lq917835lq9",
  "name": "get_weather",
  "input": { "location": "New York, NY", "unit": "fahrenheit" }
}
```

The `name` identifies the tool, `input` holds its arguments, and the `id` goes back as `tool_use_id` in your `tool_result`. As for the arguments, no. The block above might answer nothing more than "What's the weather?", a prompt with neither city nor unit. When a required parameter such as `location` is missing, Claude, particularly Claude Sonnet, might guess values, though this behavior is not guaranteed.